After a teammate made a parent folder group-writable so that several people could edit scripts, Lucas found that the proxy would no longer come up.

Claude Code's self-hosted Agent Proxy checks its request hook, the executable named `request` in the folder that `SELF_HOSTED_AGENT_PROXY_HOOKS_DIR` names, and refuses to start in these cases:

* `request` isn't a regular file with an execute bit.
* The folder, `request`, or any directory above them is group- or world-writable.
* The folder, `request`, or any directory above them is owned by anyone but root or the proxy's account.

Lucas has to inspect the whole path, not only the file. For `/etc/agent-proxy/hooks/request`, that includes `/etc/agent-proxy` and the directories above it. A missing folder or file is treated differently: the proxy starts without a hook and logs `agent_proxy_hook_missing`.